**Q: I run observability for our platform team. What usage data does Claude Code emit, and how do I get it into Google Cloud Monitoring?**

Claude Code's OpenTelemetry metrics and events report usage and estimated cost, broken down by skill, plugin, agent and MCP server. You send them over OpenTelemetry Protocol (OTLP) to tools you already run, such as Google Cloud Monitoring. There are two routes. One is through an OpenTelemetry collector. The other is to have the data relayed by the Claude apps gateway, the self-hosted service that runs between Claude Code and Claude on Google Cloud, which gives you centralized OpenTelemetry configuration. The cost figures in this telemetry are estimates.